On Amazon Bedrock, the role of data processor belongs to the cloud provider, not to Anthropic. For controls equivalent to Anthropic's zero data retention (ZDR, under which prompts and responses are not stored at rest) or HIPAA readiness (retention with safeguards for protected health information), consult Bedrock's own data retention and compliance policies. Claude Platform on AWS is a different offering, and there Anthropic is the processor.